A gym's membership chatbot, built with the Python Claude SDK, should email the owner when the Claude API reports a payment problem. The developer knows that this is status 402, `billing_error`, but finds no exception class named for it.

Statuses without a dedicated class are handled through `APIStatusError` in the `anthropic` package. It catches every error response, and its `status_code` tells which status arrived:

```python
try:
    ...  # Claude API call
except anthropic.APIStatusError as e:
    if e.status_code == 402:
        ...  # notify the owner about billing
    else:
        raise
```

`APIStatusError` has a second job in Python. A streamed response can deliver an error event after the API has already returned a 200, and this same class catches that event. Since the class is broad, narrower handlers such as `RateLimitError` for 429 go above it.